**Q: How many standard ways are there to coordinate multiple agents, and what are they called?**

Five cover most cases. According to Anthropic's article "Building multi-agent systems: When and how to use them," most multi-agent architectures follow one of these coordination patterns: generator-verifier, orchestrator-subagent, agent teams, message bus, and shared state. A multi-agent system here means several LLM instances running with separate conversation contexts and coordinated through code. The patterns differ in how that coordination happens, for example through a lead agent that delegates, through a router, or through a store that every agent reads and writes.